**Q: I want to contribute a how-to for the Anthropic SDK for Rust. I assume there's a guides directory in the repo where it belongs?**

There isn't one. The CLAUDE.md of anthropics/anthropic-sdk-rust, its file of rules for contributors, says the repository has no guides. How to use the SDK is explained on the SDK's page of the docs site. What a caller must know about a particular item goes in that item's own docs, in a line or two.

If those docs include code, it has to be working code: every code block compiles. Any wrapper that a snippet needs around it is written as hidden lines.